**Fixing a refused artifact publish: invalid UTF-8 or `U+FFFD`**

Claude Code's messages `the source file is not valid UTF-8 text` and `the source file has the replacement character U+FFFD` usually need nothing from you, since Claude rewrites the file and publishes once more. The exception is a file that you wrote or exported. Save that one again as UTF-8, and swap every `U+FFFD` for the character that was lost in an earlier edit, paste, or conversion.